**How to ship a Claude API caching change with its own test**

A code change that adds prompt caching to a Claude API application can be delivered together with a cache probe, a small throwaway script that tests whether a repeated request reads from the cache. Including it means the developer who receives the change can measure cache usage before and after on their own, without relying on the author's report.

1. **Choose the request.** Pick a single request that is typical of the workload.
2. **Check what its tools do.** The probe may execute the project's tools. If any of them change state, such as by writing records, aim the probe at a scratch environment.
3. **Get approval for the spend.** These are real API calls that consume real tokens. An assistant doing the optimization on someone's behalf should run the probe only once that person has approved it.
4. **Send the request twice.** Keep both submissions byte-identical.
5. **Print the meters.** For the first and the second response alike, output `input_tokens`, `cache_creation_input_tokens`, `cache_read_input_tokens` and `output_tokens`.
6. **Set the exit code.** Fail with a non-zero status when the second response shows a `cache_read_input_tokens` of zero.
7. **Commit it with the diff.** Put the script next to the caching change, so that the recipient can run it against the old code and then against the new code.

The two runs give a direct comparison of the four meters on the same request, which shows whether the change produced cache reads.